Claude Code plan mode lets Claude read a codebase without changing anything, and Anthropic's "The AI-native SDLC playbook" recommends it as the default starting point for the Build stage. The engineer supplies the approved spec.md from the Design stage, lets Claude interview them, and corrects the plan before code is written. The approved version is committed as plan.md for later stages to check against. The playbook contrasts this with traditional practice, where the approach stays in the engineer's head and a reviewer first sees the finished diff, when rework is slow.